**How do I tell my uploads from the agent's files when downloading?**

*I uploaded two documents to a session on self-hosted Claude Managed Agents, and they appear in the file list alongside what the agent wrote. Python SDK. I only want the results on disk.*

Filter on `file.downloadable`. The list includes your own uploads, which can't be downloaded. After waiting for outputs to sync and checking for errors, run this with the client pointed at your server:

```python
betas = ["managed-agents-2026-04-01", "self-hosted-files-2026-12-09"]

for file in client.beta.files.list(scope_id=session_id, betas=betas):
    if file.downloadable:
        with client.beta.files.with_streaming_response.download(
            file.id, betas=betas
        ) as content:
            content.stream_to_file(file.id)
        print(f"Saved {file.filename} as {file.id}")
```

Each output is written under its ID because file names can repeat. The Files API is in preview on self-hosted servers.